`coworkSessionRetentionDays` is the earlier name of Claude Desktop's `taskSessionRetentionDays` managed-configuration key, which deletes tasks, with their uploads and outputs, after a set number of days without activity in third-party mode. In versions before Claude Desktop 19.28495.0 the key goes by `coworkSessionRetentionDays`. Later versions read both names, so a configuration that still uses the older name continues to be read after an update.